**Three of us started a Slack group DM and added Claude. Is that on someone's personal account like a regular DM?**

No. A group DM, meaning a Slack conversation among several people that includes Claude, behaves like a channel in Claude Tag. Claude Tag acts through its own service accounts, and the work bills to your organization instead of to a participant's seat.

Its access is the workspace's and the organization's. It does not get the access of any one channel. One exception applies to identity: when a member's own connectors serve that member's request in the group DM, that piece of work runs with their permissions and under their name.